`anthropic.RateLimitError`, `anthropic.APIStatusError`, and `anthropic.APIConnectionError` each steer this Anthropic Python SDK helper for Claude fast mode. A rate limit error removes `speed` and retries when the request was fast, and is raised otherwise. A status error below 500 is raised at once. Connection errors and statuses of 500 or higher resend the same request until `max_attempts`, 3 by default, is used up.

```python
def create_message_with_fast_fallback(max_retries=0, max_attempts=3, **params):
    try:
        return client.with_options(max_retries=max_retries).messages.create(**params)
    except anthropic.RateLimitError:
        if params.get("speed") == "fast":
            del params["speed"]
            return create_message_with_fast_fallback(max_retries=max_retries, **params)
        raise
    except (
        anthropic.APIStatusError,
        anthropic.APIConnectionError,
    ) as error:
        if isinstance(error, anthropic.APIStatusError) and error.status_code < 500:
            raise
        if max_attempts > 1:
            return create_message_with_fast_fallback(
                max_retries=max_retries, max_attempts=max_attempts - 1, **params
            )
        raise
```